The architecture note for a warehouse robot-log summarizer has one line about Claude: "Goes through Amazon Bedrock, using `InvokeModel`." The Ruby developer implementing it has to turn that line into a class name.

The Anthropic Ruby SDK offers two Bedrock clients, and the endpoint decides between them. `Anthropic::BedrockClient` is for the `InvokeModel` API on the `bedrock-runtime` endpoint, so it is the match for this summarizer. It requires the `aws-sdk-bedrockruntime` gem.

Had the note named the `bedrock-mantle` endpoint, the right class would be `Anthropic::BedrockMantleClient`, which requires the `aws-sdk-core` gem.

A third class with AWS in its name, `Anthropic::AWSClient`, is not a Bedrock client. It serves Claude Platform on AWS, a separately listed platform whose Ruby client is available in beta.